**Connecting an agent to Paddle over HTTPS**

HTTPS is the channel an agent uses to reach Paddle's pricing, billing, and integration capabilities as offered through the Claude marketplace. At the other end of the connection is a server that is remote and hosted. Paddle's marketplace listing calls it the Paddle MCP server, where MCP stands for Model Context Protocol, and it puts the connection first: "Your agent connects to it over HTTPS, then it can" perform the tasks listed.